Some Model Context Protocol (MCP) implementations need to work with peers that use the experimental `2025-11-25` tasks feature as well as peers that use the Tasks extension (`io.modelcontextprotocol/tasks`), and the two are not wire-compatible. Such an implementation can keep both flows side by side and choose one by checking which protocol version was negotiated and which client capability, legacy `tasks.*` or the extension, the peer declared. SEP-2663, created on 2026-04-27, calls this shimming at the SDK level.